**`list_custom_skills`**

`list_custom_skills(client)` returns the custom skills in a workspace. It is a Python helper of the Claude Cookbook notebook "Building custom Skills for Claude" (October 15, 2025), not a method of the Anthropic SDK, and `client` is an `Anthropic` client. For each skill the notebook prints `display_name`, `skill_id`, `latest_version_id` (labeled as the current version) and `created_at`. The `updated_at` field is printed only when it is present.

```python
my_skills = list_custom_skills(client)
for skill in my_skills:
    print(skill["display_name"], skill["skill_id"])
    print(skill["latest_version_id"], skill["created_at"])
    if skill.get("updated_at"):
        print(skill["updated_at"])
```